A marketing manager sends Dev, the company's Claude administrator, a Slack link and asks him to remove Claude's record of that scrapped brainstorm. Dev searches for the long number from the link in his session list and gets no match.

The number needs a period. Claude Tag stores Claude's Slack work as sessions, and the Compliance API's list of remote sessions identifies a thread by `channel_id` and `thread_id` in each session's `slack` field. The `thread_id` is the number after `p` in the link to the thread's start, with a period before its last six digits:

```
https://example.slack.com/archives/C0456EFGH/p1700000000000100
channel_id: C0456EFGH
thread_id:  1700000000.000100
```

If the link points to a reply, Dev reads the `thread_id` from its `thread_ts` parameter instead. Deleting the matched sessions needs the Enterprise plan with the Compliance API enabled, and the delete endpoint is in beta.